**I'm scoping the work for offering EFS in our Claude-based product. What goes into the organization-level setup, and how often is it repeated?**

It is a one-time job with three parts. To set up your organization for offering Enterprise Frontier Safeguards (EFS) to customers, you accept the terms, connect your bucket (the place safety data is sent when your company holds it), and create your workspaces, where EFS applies to every request once it's on.

Offering EFS is in beta and requires Anthropic's approval. Two platforms take a different route: Amazon Bedrock has a dedicated guide for applying and setting up, and Claude Models on Google Cloud (Google managed) follows the Google Cloud setup steps for platforms.